A bookkeeping firm's invoice-matching agent, built on the Claude API with thinking enabled, pulls a bank line, searches invoices, checks a vendor record and repeats until everything reconciles. To keep long reconciliations in check, the developer wrote a workaround that shrinks `max_tokens` a little on every round trip.

That workaround adjusts the wrong scope. `max_tokens` covers only the single request it is sent with, and a reconciliation spans many requests. All of them belong to one assistant turn, because a user message holding tool results carries the turn forward until Claude delivers its full response.

The Claude Platform feature that addresses the entire turn is the task budget, which hands Claude a target for the whole tool loop, from the first call to the final answer. The firm can keep `max_tokens` as the limit on each request and use a task budget for the reconciliation overall.